Citations tagged `verify`, such as those marked `[model knowledge — verify]`, carry higher fabrication risk, so an open source review memo may not go out with those tags removed, and its citations need tags showing where they came from. The memo must also name the approver that the team's practice profile specifies and must carry the work-product header. These three conditions are checked before delivery under the quality checklist of `/ip-legal:oss-review`, a skill in the ip-legal plugin of Anthropic's claude-for-legal repository.